"Do not preamble." is a short instruction in Anthropic's example prompt for legal summarization with Claude Opus 5.6 on the Claude API. It tells the model to skip introductory text and begin with the summary itself. The sentence just before it deals with gaps in the sublease agreement, directing Claude to mark anything the document does not explicitly state as "Not specified". The full line in the Python example's prompt reads:

```text
If any information is not explicitly stated in the document, note it as "Not specified". Do not preamble.
```